Two support technicians, one on Windows and one on a Mac, suspect the browser is silently blocking responses meant for the Claude Office add-in. They want evidence before asking another team to change server headers.

The add-in runs as a browser inside the Office taskpane, so a response without `Access-Control-Allow-Origin: https://pivot.claude.ai` is blocked by CORS, and the add-in's logs don't say why. Anthropic's claude-for-msft-365-install bootstrap guide gives a way to see the block directly.

They open the browser devtools inside the taskpane. On Windows this is right-click → Inspect, and on Mac they attach through Safari's Develop menu. Then they look for the request in the Network tab. A CORS block shows as a failed request with no response body, along with a console error naming the origin. The failed request's URL shows which server or bucket needs its CORS settings fixed.